The `type` and `id` fields identify the object in the example response of Get Invite, the Claude API's beta endpoint for retrieving an organization invite. There, `type` is the string `"invite"`, and `id` starts with the prefix `invite_`. This excerpt of the example shows both fields:

```json
{
  "id": "invite_015gWxCN9Hfg2QhZwTK7Mdeu",
  "type": "invite"
}
```